# Decision Guide: Where New Code Goes in the Anthropic SDK for TypeScript

The CLAUDE.md of anthropic-sdk-typescript ties the placement of code to its visibility. These questions follow its rules for `@anthropic-ai/sdk`.

**Is it plumbing that only the SDK uses?** Put it in `src/internal/`. A shared primitive belongs in `src/internal/utils/`, where `sleep` already is.

**Is it a type that forms part of the public API?** It goes in `src/core/`.

**Is it headed for `src/lib/`?** Everything there is public with one exception, `src/lib/internal/`. The package's `exports` map blocks that directory just as it blocks `src/internal/`.

**Is it a helper class?** Re-export it from the resource that creates it. A helper's first argument is the resource ID, which matches how generated methods are shaped.

**Is it an error class?** The class for an HTTP status is found in `src/core/error.ts`. Where the spec declares error codes, the class for a code extends its status class and sits in the resource file containing its details type. Both kinds are generated from the spec, so a new one is a spec change and is not hand-written.

**Should a declaration carry `@internal`?** Only when no published type refers to it. The build removes from the published types any statement whose doc comment contains `@internal`, and that includes an `import` sitting under a file-header comment. A tag that does damage surfaces in `./scripts/lint`, which type-checks the built declarations and also the generated tests against them; breaking either one fails that step.